**Q: Since we turned on the process wrapper, `claude bg-pty-host` and `claude bg-spare` have vanished from `ps`. Is Claude Code hiding its processes from us?**

No. Those are the labels Claude Code gives its background helper processes, and only the labels have gone. Once a corporate launcher is configured, for example through `CLAUDE_CODE_PROCESS_WRAPPER`, the launcher's `exec` rebuilds the argument list, so `ps` and Activity Monitor no longer show `claude bg-pty-host` or `claude bg-spare`.

This is a side effect of the launcher, not concealment, and the processes are otherwise unchanged. Claude Code itself doesn't depend on the labels, because it identifies its own processes by binary path and never by display name.